**`client.beta.organization.claudeTag.bundles.domains` (Anthropic TypeScript SDK, beta)**

This beta namespace of the Anthropic TypeScript SDK manages the domains that belong to a Claude Tag bundle, an organization-level resource found under /v1/organizations/claude_tag/bundles. It exposes five methods: `create`, `retrieve`, `update`, `list` and `delete`. In the signatures below, `client` is the SDK client.

```ts
client.beta.organization.claudeTag.bundles.domains.create(bundleID, { ...params })
client.beta.organization.claudeTag.bundles.domains.retrieve(domainID, { ...params })
client.beta.organization.claudeTag.bundles.domains.update(domainID, { ...params })
client.beta.organization.claudeTag.bundles.domains.list(bundleID, { ...params })
client.beta.organization.claudeTag.bundles.domains.delete(domainID, { ...params })
```